**The Six Data Scopes of the Find Your Great Connector Compared**

Find Your Great keeps a record of a person's work, and its connector divides what Claude can read from that record into six categories called scopes. On the consent screen, the user picks which of them to grant.

| Scope | What it covers |
|---|---|
| Work Activity | Activities, projects, decisions and meetings, including message content and meeting transcripts |
| Career Signals | Evaluations, scores against the user's level, the reasoning behind them, written day/week/month summaries, and the dated evidence each score rests on |
| Patterns | Recurring strengths, growth areas, reputational traits, and the dated moments that evidence them |
| Plans & Goals | Team goals, development plans and personal narratives |
| Impact Updates | Stakeholder updates about the user's work, and their status |
| Team | Members, teams, and how work connects to business outcomes |

Career Signals and Patterns share one feature, which is that both come with dated support. In Career Signals the dated evidence stands behind each score, while in Patterns the dated moments stand behind recurring strengths, growth areas and reputational traits.

Two other scopes both involve teams but hold different material. Team goals appear under Plans & Goals, next to development plans and personal narratives. The Team scope holds members, teams and the connection between work and business outcomes.

Message content and meeting transcripts are named in the description of Work Activity, and the status of stakeholder updates is named in the description of Impact Updates.